Eight steps lead from a blind comparison verdict on two skills to a saved analysis. The first three are reading: the comparison result, then both skills, then both execution transcripts. The next three are evaluation: instruction following, the winner's strengths and the loser's weaknesses. Step seven generates improvement suggestions, and step eight writes the structured analysis to `{output_path}`. This sequence is the process set for the Post-hoc Analyzer agent in the skill-creator plugin.